An entry in Claude's Compliance API feed where `enable_connector` joins or leaves the `disabled_admin_request_types` list is how a later toggle of connector requests, off or back on, gets recorded. A script that watches only `connector_requests_opted_in` in `ClaudeOrganizationSettingsUpdated` activities would see the initial activation and miss those toggles, because the switch produces that update type only when it is first turned on. Following both update types gives the full history of the organization switch named "Let members request connectors".